**The final memory sync**

The final sync is the first of three steps that `EnvironmentWorker` takes when a self-hosted Claude Managed Agents session with memory stores ends normally. After it, the worker flushes pending uploads for up to 30 s, then deletes the store directories under `/mnt/memory/`. The sequence applies to the worker in the Python, TypeScript and Go SDKs. It differs for interrupted sessions: a worker cancelled mid-session omits the final sync while still uploading and cleaning up, and a killed worker does none of the steps.